**Amazon Bedrock InvokeModel gateway format in Claude Code**

The Amazon Bedrock InvokeModel format is one of the API formats an LLM gateway can expose to Claude Code. Setting `ANTHROPIC_BEDROCK_BASE_URL` together with `CLAUDE_CODE_USE_BEDROCK=1` selects it. Claude Code calls these endpoints:

```
/model/{model}/invoke
/model/{model}/invoke-with-response-stream
/model/{model}/count-tokens   (optional)
```

What the gateway must forward unchanged in this format sits in the request body: the `anthropic_beta` and `anthropic_version` fields, both spelled with underscores.